A game studio's head of engineering, Aiko, is reviewing her company's Claude Enterprise security settings and notices that one check has not passed. She doesn't know whether it is important, and she has no idea which screen holds the setting.

The page she is on, Security Center, supplies both answers. Security Center is the Claude Enterprise page that shows where an organization's security settings stand, control by control. According to Anthropic's Claude changelog, when a control fails, the page shows why that control matters and where to change it.

Aiko therefore reads the explanation attached to the failed control, decides what she wants to do, and goes to the location it names to make the change. To see the list again later, she returns to Organization settings > Security posture on the web, which she can open as an Owner.